**`betaTool()`, `BetaRunnableTool` and other helpers with validation gaps**

TypeScript's `betaTool()` and PHP's `BetaRunnableTool` pass to `run` whatever the Claude SDK managed to parse. Three other tool definitions in the beta tool runner have a narrower gap: Java's annotated classes, Go's struct tags and Ruby's `BaseTool` allow a required field to be missing. With `eager_input_streaming` on, the Claude API does not validate the parameter either, so bad input can reach the tool. For any of these five, either validate inside `run` or leave `eager_input_streaming` off for that tool.